**What prompt evaluation lets a developer do**

Prompt evaluation, the automated testing of prompts written for Claude, supports three activities:

- testing a prompt against expected answers
- comparing different versions of the same prompt
- reviewing outputs for errors

Each of these gives the developer evidence about the prompt's effectiveness in place of a guess about whether it works well.